**Beyond strings and floats: what else can a Ruby schema class say?**

*My Claude structured outputs classes in the Ruby SDK hold only `String` and `Float` fields so far. Is there a richer vocabulary I haven't found?*

Four additional features are available in classes that inherit from `Anthropic::BaseModel`, the base class for describing the JSON you want back from Claude:

- `doc:` is a keyword that attaches a description to a field.
- `Anthropic::ArrayOf[T]` declares an array with typed elements.
- `Anthropic::EnumOf[:a, :b]` restricts a field to the listed values.
- `Anthropic::UnionOf[T1, T2]` declares a union type, which maps to `anyOf`.

```ruby
class Recipe < Anthropic::BaseModel
  required :steps, Anthropic::ArrayOf[String]
  required :course, Anthropic::EnumOf[:starter, :main, :dessert]
  required :servings, Anthropic::UnionOf[Float, String]
  optional :tip, String, doc: "one piece of advice for the cook"
end
```

With arrays, `min_items:` and `max_items:` are keywords on `required` or `optional`, not on `ArrayOf` itself.